Before picking a cloud, the founders of an audiobook-adaptation startup ask two questions: where can a long Claude script that stops partway be continued, and what terms cover that capability?

The capability is Resumable Messages, which is in beta wherever it is offered. It is available on the Claude API, Claude Platform on AWS, Microsoft Foundry, Claude Models on Google Cloud (Anthropic managed and Google managed), and Amazon Bedrock. AWS GovCloud is excluded, and `bedrock-runtime` supports it through InvokeModel only, not Converse. The beta header is `resumption-2026-10-08`, and requests on a cloud platform must send the beta header too.

As a beta feature, Resumable Messages is provided under the startup's agreement with Anthropic, such as the Commercial Terms of Service, together with the Beta Services section of the Service Specific Terms.